# The QuickDesign skill for Claude Code

QuickDesign's command-line tool, `@quickdesign/cli`, was built so that a person or a Claude Code agent can drive the QuickDesign stack from a terminal. The link between the two is a skill shipped inside the npm package. It consists of a `SKILL.md` file and reference documents for each domain: image, video, Spy Brands (the competitor ad library), Brand DNA and UGC pipelines.

The README recommends installing it with `quickdesign init`. That command copies the bundle into `~/.claude/skills/quickdesign/`, and Claude Code picks it up when the next session starts. For manual inspection or copying, the bundled files live here:

```
$(npm root -g)/@quickdesign/cli/skills/quickdesign/
```

With the skill in place, according to the README, a request such as "generate a UGC ad for this product page" or "analyze Kizik's recent ads" routes through it, and the skill calls `quickdesign …` commands on the user's behalf.

Among the CLI's commands, the `brand` group offers two ways to learn about a brand. `scrape <url>` runs synchronously and returns colors, fonts, logo and description. `dna <url> [--output json|events]` performs the full Brand DNA extraction via Claude, streamed over SSE (server-sent events). Its default output is the final JSON, while `--output events`, meant for agents, emits every frame as NDJSON, one JSON object per line.

The Smart Ad Creator group, `ad-creator`, covers products. Its `concepts [--human]` command lists the available concept slugs, and `analyze <product-url>` pulls out a product's name, images, features and audience. A single-concept ad is produced as an async job by `generate --product-url --concept <slug> [--brand-kit] [--wait] [-o path]`.